A home renovation app confirms orders with a simple rule: if Claude asked "Shall I place the order?" and a `user` message followed, the homeowner agreed. Then a supplier's price quote, fetched in the background, came back first, and the order went through without the homeowner typing anything.

The rule breaks with async tools on the Claude API. After Claude ends its turn, the application can send a `user` message that contains only late results, meaning tool results that arrive later in the conversation than their calls. The user didn't write that message, so the application shouldn't count it as approval of a risky call in Claude's next response. The renovation app should record approval from the homeowner directly and refuse the order call until its own records show that approval.